# Where to look: a lookup card for the Access Transparency log

This card maps common needs to the part of Anthropic's transparency log that serves them. The log is in beta and is included with Access Transparency, which eligible Claude Platform customers can have enabled. A *leaf* is one event's entry in the log. A *checkpoint* is a signed statement committing to all leaves so far.

| You need | Use | Caveat |
|---|---|---|
| Access to the log | The Compliance API, with your Activity Feed key and scope | All log endpoints return `404` until the first Access Transparency event after enablement is recorded, since that event creates the log. |
| An event's position | `transparency_log_leaf_index` on the Activity Feed event | The first leaf is 0. The field's presence proves nothing. |
| Evidence that an event is committed | An inclusion proof, which places the event at its position under a checkpoint | It vouches for that one served event. |
| All committed events | The entry bundles, which hold every leaf | Inclusion proofs cannot by themselves show that the feed listed every leaf. |
| Proofs computed on your side | Tiles of hashes, which are static and cacheable | You fetch the hashes and do the computation. |
| A parser | Tooling built for C2SP tlog-tiles, the open specification the log follows | Endpoints and response shapes can change during the beta. |

**Using the rows together.** Suppose a feed event carries `transparency_log_leaf_index` equal to 2. It points to the third leaf. Verify its inclusion proof before you regard it as committed. If you also want to know what occupies positions 0 and 1, the entry bundles will show you, whether or not you collected those events from the feed.